The secret in a print shop's password manager has powered its quote-drafting tool for a long time. After the shop starts paying for Claude through its AWS account, the developer points the tool at the new endpoint, keeps the old secret, and can't get a request through.

That secret came from the standard Claude Console at platform.claude.com, where keys are issued for first-party API access. The Claude Platform on AWS endpoint doesn't accept such keys, because its API keys are managed in the AWS Console. To get a working one, he opens the AWS Console, goes to **Claude Platform on AWS → API keys**, clicks **Generate a key** and copies the key value. He supplies it by setting the `ANTHROPIC_AWS_API_KEY` environment variable or by passing it as an option when creating the SDK client. His principal also needs the `aws-external-anthropic:CallWithBearerToken` IAM action.